**My manager wants a list of what is still our responsibility once we adopt the Claude SDK helper for message threads. What goes on it?**

Five items stay in your code with this beta feature, which holds the conversation on the server between turns:

1. Moving the conversation to a fallback model. Start a new thread from the helper's params with that `model` and no `fallbacks`.
2. Retrying a dropped stream. The helper doesn't retry; call `send()` with no messages to resend the turn.
3. Continuing from only a compaction summary, which takes a new thread that you start.
4. Handling `thread_fingerprint_mismatch` and `thread_unsupported_request`, which reach your code by default.
5. Resending messages when a call fails before a response starts, because the helper drops them.